**Q: Our gateway allowlists `dangerous-tool-use-2026-09-03` in the beta header. Good enough for Claude Desktop Auto mode?**

Not quite; add the second value too. For the model provider's Auto mode review, a request's `anthropic-beta` header carries one of two values, and newer versions of Claude Code send the later one:

```
anthropic-beta: dangerous-tool-use-2026-09-03
```

```
anthropic-beta: dangerous-tool-use-2026-10-15
```

Each request has one or the other, so an LLM gateway serving Claude Desktop must accept both and pass whichever arrives through unchanged. An allowlist with only the September value misses requests from newer Claude Code versions.